**Why do my RAG chunks come back wrong even when the right text is in the index?**

*I split my reports into chunks for a RAG setup with Claude, but retrieval keeps missing passages that obviously belong to the topic. Is there a known fix?*

One common cause is the chunking itself. Once a document is split into pieces, each piece loses its tie to the document it came from, so the retriever judges it in isolation. Contextual retrieval is a technique designed for this problem, and Claude Academy teaches it in the "Claude with Amazon Bedrock" course. It raises the accuracy of a RAG (retrieval-augmented generation) pipeline by having Claude add a short piece of document-level context to every chunk before the chunk is stored, which restores the connection that splitting removed.